**I'm new to sales automation and came across Spara while browsing Claude plugins. What jobs do its agents actually take on day to day?**

Spara's listing in the Claude Marketplace names five jobs for its AI agents. They engage and qualify every website visitor, and they run interactive AI product demos. They also reactivate dormant leads, follow up after events, and handle customer onboarding. Those tasks stretch from a visitor's arrival on a website to getting a customer started, which matches Spara's statement that its agents work "across the full sales cycle." This is Spara's own description of what its agents do, and it says they carry out this work by talking directly to buyers over chat, phone, email and text.